**`run_tool`: a dispatcher for multiple Claude tools**

`run_tool` is the Python dispatcher function in the Claude Academy course on Claude with Google Cloud's Vertex AI. It takes a tool name and a tool input, checks the name, calls the corresponding function with the input unpacked as keyword arguments (`**tool_input`), and returns that function's result. Each tool has its own branch following the same pattern.

```python
def run_tool(tool_name, tool_input):
    if tool_name == "get_current_datetime":
        return get_current_datetime(**tool_input)
    elif tool_name == "add_duration_to_datetime":
        return add_duration_to_datetime(**tool_input)
    elif tool_name == "set_reminder":
        return set_reminder(**tool_input)
```